# Calling Claude from an AWS account with Amazon Bedrock

Claude in Amazon Bedrock is the route for developers who want to reach Claude from inside their own AWS account. The developer signs in with AWS, and the usage appears on the AWS bill. An Anthropic API key is not part of the setup.

Amazon Bedrock exposes Claude at two endpoints, which are web addresses that code sends requests to. One is named bedrock-mantle and the other bedrock-runtime. Anyone starting a new app should look at bedrock-runtime first, for two reasons: AWS recommends it for most new apps, and certain Claude models can be reached only through it. The rest of this passage describes bedrock-mantle with Python.

Three things must be in place before a first reply through bedrock-mantle:

- an AWS account
- Python 3.10 or later
- the AWS CLI, which is the tool for using AWS from a terminal

In Anthropic's Python SDK, the library for calling Claude from code, requests to bedrock-mantle go through a client object named `AnthropicBedrockMantle`:

```python
from anthropic import AnthropicBedrockMantle

client = AnthropicBedrockMantle(aws_region="us-east-1")
```

The only argument here is the AWS Region, one of the places where AWS runs its services. No secret is passed in, because the client locates AWS credentials by itself. Credentials are short-lived keys that prove to AWS who the caller is, and the ones the client can pick up include those produced by signing in through IAM Identity Center, AWS's sign-in service. A developer who has signed in from the terminal with the AWS CLI can therefore run the Python file without writing any key into it.